**First time doing this. Can I jump straight into the Entra admin portal to connect Claude, or is there something to do on the Claude side first?**

Start on the Claude side. Your organization's domain must already be verified in Claude's Identity and access settings before you configure single sign-on (SSO) with Microsoft Entra ID. This prerequisite holds whether you are on a Team plan, an Enterprise plan, or a Console organization. The Claude Help Center article "Set up single sign-on" covers the full setup path, including domain verification. Once the domain is verified, you can move on to adding Claude as an application in the Entra Admin Center.